Priya manages regional sales for a furniture wholesaler, and her weekly routine involves too many windows. She drafts slide text in an AI chat in her browser, copies it, pastes it into PowerPoint, and then returns to the browser whenever a slide needs rewording. By the fifth round trip she has lost track of which version is current.

The product that fits her problem is Claude for PowerPoint, which is also called Claude in PowerPoint. It lets a person build and edit presentations without leaving the PowerPoint app, so the copying between programs is no longer needed. Priya stays in PowerPoint, describes what she needs, and Claude generates the slides. When the content has to change later, she makes that edit with Claude in the same app.